# Definition of ready: tickets that ask for a customer-held EFS bucket

A team that runs a product on Claude Platform can use these criteria to decide when a ticket for connecting a customer's own Enterprise Frontier Safeguards (EFS) bucket leaves the backlog. A ticket moves to "ready" when every line is true.

1. **The platform is Claude Platform.** The setup steps for a customer's bucket and key are written for it. A ticket about any other platform begins with the EFS availability information instead.
2. **The customer's user profile is approved.** Onboarding is finished, and Anthropic has approved the profile.
3. **The assignee is an Organization Admin.**
4. **Access is confirmed.** The organization has checked that it has access to EFS. If the ticket includes registering the customer's key, the check extends to customer-managed keys.
5. **Region guidance went out before the region came in.** An Amazon S3 customer was sent the supported AWS regions and the check for an AWS organization policy that blocks Anthropic. A Google Cloud Storage customer was sent the supported Cloud Storage regions and the organization policies to check.
6. **The bucket details are attached.** Every customer supplies a new bucket name and its region. Amazon S3 tickets add the AWS account ID. Google Cloud Storage tickets add two values, the project number and the project ID.
7. **The assignee has read what the customer can see.** That reading comes before the connection is made.
8. **The Anthropic account team has been consulted.** This applies during the beta, before any attach or key registration.

A Google Cloud ticket that carries only a project ID fails line 6 and goes back to the customer for the project number.